Custom instruction folders stopped getting their "ours" badge in a hair-salon chain's back-office tool the day a developer removed an old preview header from the Claude API calls. The badge logic compared a field to the string `"custom"`.

The folders are Agent Skills, and dropping `skills-2025-10-02` changes what the Skills API returns. `source` was a string under the beta. Without the header it is an object:

```json
{"type": "custom"}
```

The fix is to read `source.type` instead of comparing `source` to a string. Two renames belong in the same change. `display_title` becomes `display_name`, which allows up to 255 characters and is not unique, whereas the old label was limited to 64 characters and unique per workspace. `latest_version`, an epoch-microsecond string, becomes `latest_version_id`, which holds a version ID such as `"skver_01AbCdEfGhIjKlMnOpQrStUv"`.